**Protecting a file fully, or opening it up, in Claude Code**

A file that should never change needs two permission rules on one path. The `Read` deny rule stops Edit and Write but doesn't cover NotebookEdit, so an `Edit` deny rule goes alongside it to block that tool. The opposite goal, letting Claude modify the file, calls for deleting or narrowing the `Read` deny rule through `/permissions` or settings. Both choices are responses to the Claude Code error "File is covered by a Read deny rule".